`/product-legal:customize`, a skill in Anthropic's claude-for-legal repository, tells Claude to flag the tension if a change would make the product counsel profile internally inconsistent. It gives two examples. One is AI-feature claims scrutiny turned on while no AI policy commitments are set in `/ai-governance-legal`. The other is a "fast SLA" combined with "every launch requires GC sign-off".